Priya administers her company's Claude organization, and a colleague has asked a question she can't answer from memory: for one particular integration, which of the company's access roles allow anything at all, and what does each one allow?

The beta Claude API has an endpoint for this, called List Connector RBAC Roles. It lists what each of the organization's RBAC Roles grants for one Connector. The request is a GET, and the Connector is chosen by putting its `connector_id` in the path:

```
GET /v1/organizations/connectors/{connector_id}/rbac_roles
```

Because the path names a single Connector, one call answers Priya's question for that Connector alone, across the organization's RBAC Roles. To check a second Connector, she repeats the call with that Connector's `connector_id`.